Where the workspace ID goes depends on the cloud when updating a Managed Agents session. Claude Platform on AWS takes it in an `anthropic-workspace-id` header. Google Cloud (Anthropic managed) takes it in the URL, and its curl call omits that header: `projects/$ANTHROPIC_GOOGLE_CLOUD_PROJECT`, then `locations/global`, then `workspaces/$ANTHROPIC_GOOGLE_CLOUD_WORKSPACE_ID`. The segment `/invoke` follows, and only then the ordinary API path `/v1/sessions/$SESSION_ID`, which selects the beta Update Session operation when called with `POST`.